**A safety review for tool calls outside the allowed tools**

Some tool calls need permission yet fall outside a step's allowed tools. The anthropics/claude-code-action repository's CLAUDE.md describes a mode in which such a call goes ahead only after Claude Code's safety review passes it. The model matters here: with anything older than `claude-opus-4-6`, Claude Code reverts to its default permission mode, so `claude-opus-4-6` or a newer model is required. This is auto permission mode, requested on a Claude Code action step by passing `--permission-mode auto` in `claude_args`.